**`ZOOM_ROLE`**

`ZOOM_ROLE` sets the signature role in a Zoom Meeting SDK app, with `0` meaning attendee and `1` meaning host. The Meeting SDK reference in the Zoom plugin for Claude, a partner-built plugin in Anthropic's knowledge-work-plugins repository, marks this `.env` variable as conditionally required and says the app's own logic sets its value. An attendee signature role looks like this:

```
ZOOM_ROLE=0
```